Visibility into lost data, without blocking the document, is the aim of a check made just before a tear sheet is built. A missing or empty intermediate file that the chosen audience type expects produces a printed warning, and generation then goes ahead, using "N/A" labels and skipped sections where data is absent. To find such gaps, Claude opens every file with its own read operation and prints a summary headed `=== Tear Sheet Data Verification ===`. The S&P Global plugin's tear-sheet skill in anthropics/financial-services calls this soft gate Step 3c.